# Self-test: data arrangements for Claude

Cover the answers and try each item. EFS stands for Enterprise Frontier Safeguards, a beta offering for eligible organizations, and ZDR stands for Zero Data Retention.

**1. Which arrangement runs no automated safety monitoring?**
Legacy ZDR. It retains no Sealed Safety Data (the encrypted prompts, responses and model reasoning), and the trade-off is limited model and capability access.

**2. Which arrangement is ZDR and also reaches Claude's most capable models?**
EFS. Anthropic runs automated safety monitoring, and the Sealed Safety Data is stored in the customer's bucket.

**3. Which arrangement is the default, and where does its Sealed Safety Data live?**
Anthropic managed. It offers Claude's most capable models with Anthropic-run automated monitoring, and the data is kept in Anthropic-managed storage.

**4. Name the two matters that Enterprise Data Controls covers on Anthropic managed.**
The first is review: Safety Cases, meaning the cases that monitoring flags, go to a small, specialized team at Anthropic or to the customer's team. The second is the encryption key, which is either Anthropic-managed or the customer's.

**5. An organization adopts EFS. Which invoice changes?**
The cloud provider's. It bills for the bucket as usual, including reads, writes and data egress. Anthropic has no fee for EFS, and EFS alters neither API pricing, rate limits nor model behavior.

**6. Under what terms is the EFS beta available?**
Under the organization's agreement with Anthropic, such as the Internal use only terms, the Commercial Terms of Service and the Service Specific Terms.

**7. Is EFS limited to an organization's own use?**
No. A separate path exists for offering EFS to one's own customers.